`inference.list_models` is one of two things to check when a self-hosted Claude Managed Agents server with `inference.provider` set to `bedrock` can't read Amazon Bedrock's model list. The other is the list permissions. The symptom appears when you save an agent that names a model newer than the server's release: the save fails with `model is not supported` because the server hasn't found the model.